Duplicate itineraries keep appearing in a school field-trip organizer. Its backend resends the teacher's request whenever the agent's session leaves the running state unexpectedly, a retry loop the developer added early on.

Claude Managed Agents (beta) already retries transient errors automatically. `session.status_rescheduled` means a transient error occurred and the session is retrying on its own. The thread-level equivalent is `session.thread_status_rescheduled`, sent when one session thread hit a transient error and is retrying. On either event, the organizer can show "trying again" and leave the request alone.

Errors during processing are reported separately by `session.error`. It includes a typed `error` object with a `retry_status` field (`retryStatus` in Java and PHP, `RetryStatus` in C# and Go), which the backend can read before deciding what to tell the teacher.